**Q: Can I get Claude Code to run my own checks before every commit, without reminding it each time?**

Yes, in Claude Code v2.1.286 or later. Give it a skill named `verify` or `simplify`. A skill is a `SKILL.md` file of instructions that Claude can run. When a session starts with that skill in place, Claude Code's commit instructions tell Claude to run it right before each commit. Changes to docs or tests are the exception.

Three conditions must hold at the start of the session:

- The skill loads from the enterprise, personal or project location, for example `.claude/skills/verify/SKILL.md` in your repository.
- Claude is allowed to invoke the skill.
- The `includeGitInstructions` setting is not turned off.

If any of the three fails, Claude doesn't get the instruction.